A consultant has finished a research run on a client's surgical device and needs to find the readable report among several output files. In the clinical-trial-protocol-skill from Anthropic's anthropics/life-sciences repository, results are stored as waypoints, which are JSON and Markdown files in the `waypoints/` directory. After Step 1 of Research Only mode completes successfully, the skill has Claude read two of them. The file `waypoints/intervention_metadata.json` supplies the intervention details, and `waypoints/01_clinical_research_summary.json` supplies the research findings. Claude then writes a formatted markdown summary to `waypoints/research_summary.md`. That last file is the one the consultant wants. The two JSON files are its inputs, and the similar name of `01_clinical_research_summary.json` should not be confused with the finished Markdown report.